**Q: Odd thing. Our lookup assistant on Claude Fable 5.1 fires several tool calls at once, while our homegrown coding agent on the same model asks for one at a time. Why the difference?**

The difference is whether the request spells out what to fetch. When a request names several things, Claude Fable 5.1 usually issues parallel tool calls, meaning several calls in one response. In coding and computer-use loops, the next independent calls are often only implied by the task, and there the model might issue one call in each turn. Custom coding agents like yours, bash-and-editor harnesses and computer use are the settings where this shows up. Answer quality isn't affected, though every extra turn costs tokens, a round trip and wall-clock time. A one-sentence nudge at the end of the current request addresses it.